**Short main file, long guides on demand**

Form-filling instructions, a full method reference and a set of usage examples can all ship with one Agent Skill without being loaded every time the Skill is used. Each goes in its own file, and `SKILL.md`, the Skill's main instruction file, carries only the YAML frontmatter, a quick start and pointers like these:

```markdown
## Advanced features

**Form filling**: See [FORMS.md](FORMS.md) for complete guide
**API reference**: See [REFERENCE.md](REFERENCE.md) for all methods
**Examples**: See [EXAMPLES.md](EXAMPLES.md) for common patterns
```

Claude opens `FORMS.md`, `REFERENCE.md` or `EXAMPLES.md` only if the work calls for it. This progressive disclosure pattern goes by the name "high-level guide with references".